Compaction in Managed Agents is always on. It compacts a session's conversation history so that the history fits the context window, and the developer does nothing to enable it. Usage differs from the Claude Messages API, where threshold compaction (beta) is something a request must opt in to with a `compact_20260112` edit.